After a team swapped the Claude model behind its meeting-notes summarizer, the cost per summary shifted more than the change in token prices explained. The commit had touched only the model name, so the developers suspected a billing error.

Their requests to the Claude API never set `effort`, a setting that exchanges cost for intelligence. Default effort differs by model. A request that leaves `effort` unset can therefore run a level higher or lower after a model change, even though no other line of code moved.

To test this explanation, they look up the default effort of both the old and the new model in Anthropic's current documentation, since defaults change across releases and shouldn't be assumed. The cost profile then records which level the summarizer actually runs at, and whether that level was ever swept against an eval.